Between two parent meetings, a high school teacher named Priyanka has about ten free minutes. Last night she completed the lesson "Next Token Prediction" in a Claude Academy course, and she wants to know whether the follow-up lesson is short enough to fit into this gap.

It is listed as short enough. The follow-up is "Try It Out: Next Token Prediction", which is Lesson 5 of 13 in the course "AI Capabilities and Limitations", and Claude Academy lists it as taking 5 minutes. The lesson before it is "Next Token Prediction", the one she just finished, and the lesson after it is "Knowledge".

Priyanka can go straight to it at academy.claude.com/courses/ai-capabilities-and-limitations/try-it-out, where the header reads "Lesson 5 of 13". She can leave "Knowledge" for her next free period.